**A text adventure enters a new chapter**

A game built on the Claude Messages API has run for many turns, and the player reaches a chapter with different narration rules. The developer wants those rules applied from now on without invalidating the prompt cache for the earlier turns. On supported models, the tool for this is a mid-conversation system message: an entry in `messages` whose role is `"system"`, inserted right after the player's `user` turn. It isn't a one-time note. Each later request keeps it in the same spot in the history.

```json
{"role": "system", "content": "Narrate chapter two in the present tense."}
```